Fifteen agents lose their in-flight work if sixteen share a worktree and one of them runs `git reset`. A `git checkout` in a shared worktree is destructive in the same way. To prevent this during a language migration, git commands that mutate state are denied to agents, while `git status`, `git diff` and `git log` remain permitted, since they are read-only and serve reviewers as evidence. These are the git rules of the `settings.json` template in the Claude Code Migration Kit.